**Pre-flight checklist: before the first call to the Claude Enterprise Analytics API**

A developer can walk through these items with the primary owner of the Claude Enterprise organization. The items follow the order of setup.

**In claude.ai, done by the primary owner**

1. The API settings page is open. It is labeled **API** under **Organization settings**, at https://claude.ai/admin-settings/api-access.
2. The **Analytics API** toggle on that page is turned on.
3. In the **Keys** section, the owner clicked **Create key** and gave the key a name.
4. The `read:analytics` scope was selected before the owner clicked **Create**.
5. The secret shown on screen was copied into the team's secrets manager.

**In the client, done by the developer**

6. Request URLs begin with `https://api.anthropic.com/v1/organizations/analytics/`.
7. Each cURL request sends the new key, called an Analytics API key, in the `x-api-key` header.
8. Each cURL request includes the `anthropic-version` header as well.

**Expectations, agreed by both**

9. The key is an Enterprise Admin API key with the `read:analytics` scope, and it works with two APIs. One is the Claude Enterprise Analytics API. The other is the Usage and Cost Analytics API, so the same key can be used there for token usage and cost data.
10. The project plan contains no calls to Admin API endpoints, such as members or invites, that rely on `read:analytics` alone. If the service must reach those endpoints, the Enterprise Admin API key needs other scopes, and that should be settled before coding starts.